**Private channels in Claude Tag**

A private channel is where Claude Tag, which lets a team ask @Claude for help inside its workspace channels, should handle work that only specific people should see. Typical cases are people matters, finance, legal work, and a customer escalation that carries confidential detail. Teams already keep such material in a private channel, and Claude respects the same boundary the channel sets for people. To get team help from Claude on restricted work, a member asks Claude inside that group's private channel.